Auto-approval of commands in permission mode was something Claude Code offered for Bash before it offered it for PowerShell. Release 2.1.119 closed that gap. Since then, approval can be granted automatically for commands from either shell, because the release extended the Bash behavior to commands run by the PowerShell tool.